A developer at a law firm is testing an archiving service that pulls records from Anthropic's Compliance API, the `/v1/compliance/*` endpoints. A misconfigured worker looped overnight with bad credentials, and she wants to know whether it drained the request allowance that other workers depend on.

The answer depends on how the requests failed. Requests that fail authentication are rejected before the rate limiter and consume no quota. That covers a missing key, an unrecognized key, and a Claude API key sent where a Compliance Access Key or Admin API key is required.

A valid key without the endpoint's required scope is different: each request consumes one quota unit before the 403 is returned, so such a loop does spend the shared 600 requests per minute. The exception is the Security posture endpoint, which checks scope before the rate limit, so its 403 uses no quota.